**Unset, `false`, `true`: how do the three states of `risk_detection.serve` differ?**

*Reviewing a config PR for self-hosted Claude Managed Agents. The author says `true` is identical to the default.*

They aren't identical. The setting decides whether the server offers risk detection:

- **Unset:** the feature is offered if the server can run it.
- **`false`:** the feature is off.
- **`true`, written by you:** three conditions now keep the server from starting.

With `serve: true`, startup fails when `retention_age` is under `672h`, when the file has a `mail` section with only one of `mail.username` and the password set, or when the server is set up for several tenants. Check the PR's config against all three before you approve it.